An intern at a veterinary supply distributor has one afternoon to prove that Claude can produce a product catalog as a real file. Her work machine has a terminal but no programming language set up, and she wonders whether that rules out the experiment.

It doesn't. The feature she needs is Agent Skills in the Claude API, which extend Claude with expertise such as creating documents. Getting started takes three things:

1. A Claude Console account. She can sign up at https://platform.claude.com/ or sign in to an existing one.
2. A way to send requests, either a client SDK for her language or the pair `curl` and `jq`.
3. Basic familiarity with making API requests.

With no language installed, `curl` and `jq` satisfy the second item. After creating the account, she chooses how to authenticate; signing in with the CLI is recommended for local development.